**Q: I'm on the free Claude plan. Can I use the Chrome extension, and is it just a sidebar thing?**

No, the free plan doesn't include it. Claude in Chrome is available on the paid plans: Pro, Max, Ultra, Team, and Enterprise. You need an active subscription to one of those.

It also isn't limited to the sidebar. You can use Claude in Chrome in three places: the Chrome side panel, Claude Cowork, and Claude Code. If you join through an Enterprise organization, note that the Cowork version of the side panel depends on an owner enabling both Claude in Chrome and Cowork in the cloud. Until that happens, the side panel uses the classic experience.